**From the terminal to the phone**

Kenji, a backend developer, spends his day in Claude Code and needs a short deck explaining a database migration to his team. He expects to switch to a browser for it, and he worries about spotting a typo during his commute with only a phone in hand.

A deck like this is a Claude artifact, work Claude builds that has its own page and link for sharing. There are four places to start one: on the web, in the desktop app, in the mobile app, or in Claude Code. Kenji can therefore ask for the deck in Claude Code.

The commute is covered too, since a doc, deck or design can be edited in the Claude mobile app. He finds the deck on the Artifacts page in the sidebar, which holds everything he has made regardless of where it began.